**Troubleshooting cells and edits in Claude Sheets**

These entries cover Claude Sheets, the spreadsheet inside Claude (beta on Pro, Max, Ultra, Team, and Enterprise plans).

**A cell shows an error.** If you can edit the sheet, select the cell and choose "Fix with Claude." Review the fix, then select "Keep" or "Discard." When the option reads "Ask Claude to fix" instead, it opens the chat.

**You don't know the formula syntax.** With edit access, type = in the cell, describe the calculation in ordinary words, and select "Write this formula," then "Keep" or "Discard." A simple request such as "=sum B2 to B5" may show the formula immediately for you to select.

**Claude made a change you don't want.** Look for the card that reports what Claude updated. If it shows "Undo," that reverses only that change. The card disappears a few seconds after you return to the sheet, or as soon as you work in the cells. From then on, the route back is restoring an earlier version in Version history, which also removes edits made after that version.

**A value changed and you don't know who did it.** Right-click the cell and select "View history" to see recent edits to the cell or its row, with who made them and when.

**Find and replace skipped some cells.** Ctrl+H (Cmd+Shift+H on Mac) works on text in the current tab or the selected cells, and it cannot alter formula results, dropdowns, or checkboxes.

**You forgot a shortcut.** Select a cell and press Ctrl+/ (Cmd+/ on Mac) for the full list.